**Q: How do I force a prompt for the M365 write tools that otherwise run silently? We already block some with a wildcard.**

Set each one to `"ask"` in the `toolPolicy` of the local Microsoft 365 connector's entry in Claude Desktop. There are 31 such tools: 16 Outlook draft, label, filter, trash, and batch tools (such as `outlook_batch_delete_messages` and `outlook_create_filter`), 11 file and list tools (such as `sharepoint_delete_item` and `sharepoint_create_sharing_link`), plus `onenote_create_page`, `onenote_delete_page`, `onenote_update_page`, and `teams_create_chat`. Be careful with your wildcard: `"ask"` under a tool's exact name overrides a `"blocked"` for `"*"` or a wildcard. Leave out every tool that you block, or naming it will undo the block.